Before an organization on Claude Platform on AWS attaches its own customer-managed encryption key (CMEK) to a Workspace, a key policy that uses the compartment condition needs the Workspace's encryption compartment identifier in it. The order matters because validation happens at attachment and checks the key against that identifier. Other organizations work differently: their required key configuration, described in the CMEK integration guide, contains a separate validation value. The identifier is `compartment_id`, readable from the `anthropic_beta_workspaces` data source in the Anthropic Terraform provider.